For an internal dashboard at an online tutoring company, a developer wants a preview of ten pending or recent invitations. He passes `limit=10`, loops over the result, and gets far more than ten rows.

That is how the Claude Admin API list methods work in the Python SDK. The methods that list organization users, invites, workspace members, and API keys automatically fetch more pages while the code iterates. The `limit` argument is therefore the page size, not the total number of results. A plain `for` loop walks the whole list without hand-written paging code, and a preview has to stop the loop itself.

```python
import anthropic

client = anthropic.Anthropic()

invites = client.organization.invites.list(limit=10)

for count, invite in enumerate(invites, start=1):
    print(f"{invite.id}: {invite.email} ({invite.status})")
    if count == 10:
        break
```